**Why SEP-2243 chose header-based routing**

Header-based routing won over path-based routing in SEP-2243, the Model Context Protocol (MCP) proposal created 2026-02-04 for Streamable HTTP, for two reasons. The first was backwards compatibility: paths would have required every existing MCP server to take a major update and potentially support two sets of endpoints, while headers need minimal client-side changes. The second was infrastructure: load balancers, proxies and web application firewalls (WAFs) can route and process requests without parsing the body, which outweighs added complexity in some frameworks. The SEP is Final and historical.